**Q: Our developers run Claude Code inside WSL on Windows machines. Can WSL pick up the managed settings we already push through Windows policy?**

Yes. The Claude Code setting `wslInheritsWindowsSettings` has WSL read managed settings from the Windows policy chain. Managed settings are the ones your organization deploys, as opposed to the files that individual developers edit.

The key itself is managed-only, so it must be part of what your organization deploys. A developer can't enable the behavior from the user file `~/.claude/settings.json`, the project file `.claude/settings.json` or the local file `.claude/settings.local.json`, since `wslInheritsWindowsSettings` has no scope in any of those.